**Finding the chat behind an artifact version**

Starting from only an artifact version ID, a Claude API client can find out which chat the artifact belongs to, with no need to download the artifact's text. It sends the ID to the compliance endpoint `GET /v1/compliance/apps/artifacts/{artifact_version_id}` and reads the chat identifier from the metadata that comes back. That string is stored in the field `claude_chat_id`.